Questions such as spend per developer/model, tool success and latency, hook wait time, or per-turn and per-session behavior in Claude Code can be answered with ready SQL queries over BigQuery. The data sits in partitioned tables, with a separate table for each event type: completed hook executions, assistant responses, tool results, tool decisions and API requests. Both the tables and the queries come from the Claude Code OTel quickstart, which also sends Claude Code's OpenTelemetry data directly to the Google Cloud Observability suite, Cloud Logging and Cloud Monitoring included.